**Turning on fast mode in an app that already has refusal fallback**

*Hi! Our SDK client has retried refusals happily for weeks. Product now wants `speed: "fast"` on chat requests for snappier replies. Can I just add it?*

Check your fallback list before shipping. Client-side fallback (beta middleware for the Messages API) resends your original request to the next model, and it doesn't strip the fast mode setting along the way. The retried request still says `speed: "fast"`. When the fallback model lacks fast mode, that retry can fail, so a refusal that used to end in an answer may stop doing so. For any fallback model without fast mode, `speed: "fast"` has to be removed from the retry; the middleware won't remove it on its own.